`AnthropicClient client = new();` creates a Claude API client in the Anthropic C# SDK that is configured from the environment. The variables involved are `ANTHROPIC_API_KEY`, `ANTHROPIC_AUTH_TOKEN` and `ANTHROPIC_BASE_URL`.

```csharp
using Anthropic;

AnthropicClient client = new();
```

Environment variables are one option. A program may set the options manually as properties on the client, and it may also combine manual properties with environment variables.